# Explainer: can a model be its own advisor, and do pairs work in both directions?

An advisor in the Claude API advisor tool (beta header `advisor-tool-2026-03-01`) must be at least as capable as the executor, the model that the request runs on. Equal capability is allowed, and an invalid pair returns `400 invalid_request_error`.

**Self-advice.** Every executor except `claude-haiku-4-5` may name itself. Claude Haiku 4.5 is a valid advisor for no executor, although as an executor it, like `claude-sonnet-4-6`, accepts all 17 advisor models. Those two are also the only executors that take `claude-sonnet-4-6` as advisor.

**A two-way pair.** `claude-opus-4-7` and `claude-opus-4-8` advise themselves and each other. Their shared list has 13 entries: the two of them, `claude-sonnet-5-5`, `claude-sonnet-5-6`, `claude-opus-5`, `claude-opus-5-5`, `claude-opus-5-6`, and the 5, 5.1 and 5.2 versions of Fable and Mythos.

**A one-way pair.** `claude-sonnet-5-6` can advise `claude-sonnet-5-5`, and the reverse is invalid. Both executors accept the six Fable and Mythos models, `claude-opus-5-6`, `claude-opus-5-5`, `claude-opus-5` and `claude-sonnet-5-6`, but `claude-sonnet-5-5` appears only on its own list of the two.

**Directions that family names get wrong.** The words Opus, Sonnet and Haiku do not settle a pairing.

- `claude-sonnet-5-5` can advise a `claude-opus-4-8` executor. A `claude-sonnet-5-5` executor returns a 400 for Claude Opus 4.8, and for Opus 4.7, Opus 4.6, Sonnet 5 and Sonnet 4.6 as well.
- `claude-haiku-5-5` and `claude-sonnet-5` can each advise `claude-opus-4-6`, while neither accepts `claude-opus-4-6` when it is the executor.